**Q: Doesn't Anthropic expect AI agents to stay mostly a coding thing?**

No. Anthropic wrote in its December 9, 2025 article on enterprise AI agents that coding had been the proving ground for agents but that "it's just the beginning." It named four areas into which agents are expanding: research, customer service, financial planning and supply chain operations. Anthropic forecast that, as this expansion happens, the organizations that build expertise now will capture disproportionate value as the technology matures. That last point is Anthropic's prediction, offered alongside survey results from the 2026 State of AI Agents Report.